An administrator at a hardware company believed project config files no longer influenced Claude's shell commands. Then he watches Claude run commands in one repository without asking for approval.

The cause is auto-allow, the Claude Code option that approves most sandboxed Bash commands with no prompt. His managed settings set `sandbox.enabled` to `true` and `sandbox.allowUnsandboxedCommands` to `false`, which in v2.1.285 or later makes Claude Code ignore some repository entries that loosen Bash sandboxing. Two things from a repository still apply: its deny entries and its `autoAllowBashIfSandboxed` value.

To control auto-allow, he sets the key in his managed policy:

```json
{
  "sandbox": {
    "enabled": true,
    "allowUnsandboxedCommands": false,
    "autoAllowBashIfSandboxed": false
  }
}
```

With `false`, sandboxed commands follow permission rules and the permission mode. A value of `true` turns auto-allow on.